Setup scripts, such as `init.sh`, are convenience tools that a developer encourages Claude to create during a task that spans multiple context windows. A script of this kind gracefully starts servers and runs test suites and linters. Its value shows when Claude continues from a fresh context window, because it prevents repeated work. Anthropic recommends the technique in its prompting guidance for current Claude models, which include Claude 4.6 and later models and Claude Haiku 4.5. The name `init.sh` is only an example.